Large files can be truncated when Claude views them through the text editor tool on the Claude API. The setting sits in the tool definition, can be left out, and requires tool version `text_editor_20250728` or later, since earlier versions are not compatible with it. A Python `tools` entry that uses it:

```python
{
    "type": "text_editor_20250728",
    "name": "str_replace_based_edit_tool",
    "max_characters": 10000,
}
```

The parameter that sets the length is `max_characters`.